**Q: If I remember right, the debugging guide in riv2025-long-horizon-coding-agent-demo points at mutation as a suspect when frontend state won't update. Correct?**

Yes. The Debugging Guide in Anthropic's archived `riv2025-long-horizon-coding-agent-demo` repository lists three checks for state that is not updating, and the first is whether the code creates new objects or mutates existing ones. The other two are verifying the dependencies in `useEffect` and looking for missing state setters.

It treats a component that doesn't render as a separate frontend issue. For that case it advises logging the component's props and its current state:

```javascript
console.log('[ComponentName] Rendering with props:', props);
console.log('[ComponentName] Current state:', state);
```